**Upgrading past Claude Opus 5.5 under Azure hosting**

An engineer runs Claude Opus 5.5 through the Messages API on Microsoft Foundry (hosted on Azure) and plans a move to version 5.6. The app relies on adaptive thinking, where Claude sets its own amount of reasoning for each request. Azure hosting lists just three Opus models for that feature: 5.5, 5, and 4.8. The Foundry option whose adaptive thinking list does include Claude Opus 5.6 is Microsoft Foundry (hosted on Anthropic), so the upgrade plan has to cover hosting too.